**Seeing why a ticket went to a given team**

Anyone running the support ticket example in the Claude Cookbook's "Basic workflows" recipe (published December 19, 2024) can read the decision behind each reply. The console shows the options, the model's reasoning and the choice ahead of the specialist's answer, as in this shortened output:

```
Available routes: ['billing', 'technical', 'account', 'product']
Routing Analysis:
...
Selected route: account
```

These lines come from the recipe's Python `route` function, which prints them before it returns the response generated with the chosen team's prompt. The function is demonstration code and not written for production.